**I run a small shop and also take appointments. I assumed the Transactional Email & Deliverability - Automations.app plugin only writes order confirmations. Is that right?**

No, its range is wider than order mail. The plugin's listing in the Claude marketplace on claude.com says that it drafts receipts, order and shipping updates, password resets, magic links, verification codes, and booking reminders. For your shop, the receipts and the order and shipping updates are the relevant ones. For your appointments, the listing includes booking reminders. The other three types deal with account access: password resets, verification codes, and magic links, which are sign-in links sent by email.